How would the greeting-card verses read without the house style guide? A stationery company's developer wants one baseline run of the verse-writing assistant on `claude-opus-5-6` with its standing instructions removed, while production keeps working as usual.

A single Claude Managed Agents session can do both things at creation. The `agent_with_overrides` form replaces parts of the agent's stored configuration for that session only. In the Python SDK:

```python
session = client.beta.sessions.create(
    agent={
        "type": "agent_with_overrides",
        "id": agent.id,
        "model": "claude-opus-5-6",
        "system": None,
    },
    environment_id=environment_id,
)
```

Python's `None` is sent as `null`, which clears the system prompt. Leaving the `system` key out would do the opposite and inherit the style guide. The model override replaces the agent's whole `model` object, so this run uses the default effort level of `claude-opus-5-6` and the workspace's default inference geo. No new agent version is created.